Guessed field names and a project chosen on the user's behalf are two things Claude Code is told to avoid when it sets up or debugs the Sentry autofix quickstart in anthropics/claude-quickstarts. Against the first, it invokes `/claude-api` before anything else and relies on that Managed Agents reference for any SDK call it writes or edits. Against the second, it lists accessible organizations and projects with the Sentry plugin that `./start.sh` installs and asks the user to pick. An unauthenticated `sentry` MCP server is handled by having the user sign in through `/mcp`. These instructions come from the project's CLAUDE.md.